Sending many independent Claude API requests as one batch in Python starts with a list of dictionaries. Every dictionary carries a label, `custom_id`, for matching results back to the input (the Claude Cookbook's cost guide used the claim ID), and `params`, which holds the message settings such as `model` and `messages`. Below, `SONNET` is a Sonnet model ID and `prompt` is the user text. The list goes to the Anthropic SDK method `client.messages.batches.create`.

```python
request = {
    "custom_id": "CLM-009",
    "params": {
        "model": SONNET,
        "max_tokens": 16_000,
        "messages": [{"role": "user", "content": prompt}],
    },
}
batch = client.messages.batches.create(requests=[request])
```